The owner of a small logistics firm pays a contractor to build features for her dispatch software, and she wonders how long one round of work might take when AI agents do the coding. Anthropic's 2026 Agentic Coding Trends Report gives two ranges for the software development lifecycle (SDLC), the loop from planning through release and feedback. A traditional SDLC takes weeks to months per cycle. An agentic SDLC, in which humans guide and agents execute, takes hours to days per cycle.

According to the report, the traditional stages remain. What collapses cycle time from weeks to hours is three things: agent-driven implementation, automated testing and inline documentation. The report adds that monitoring feeds directly back into rapid iteration. If the report's picture holds for her project, the same stages still occur and each round finishes sooner.